**From Claude Opus 4.7 to Claude Opus 5.6: can I still make Claude call one particular tool every time?**

You can't force a tool call on Claude Opus 5.6. Replace forced tool use with `auto` in your Messages API requests. The same change is needed from Claude Opus 5, 4.8, 4.6, 4.5, 4.1, and Claude Sonnet 5.

Two related cleanups are listed only for older starting models, in case you maintain other code:

- From Claude Opus 4.6, 4.5, or 4.1, remove sampling parameters.
- From Claude Opus 4.5 or 4.1, remove prefilled assistant turns, meaning turns where you write the start of the reply yourself.

Claude Opus 5.6 rejects both sampling parameters and prefill.